# An escalation ladder for reaching new Claude API features from Rust

When an ordinary `client.messages().create(params)` call in the Anthropic Rust SDK (beta) doesn't cover a feature, go through these rungs in order and stop at the first that applies.

**Rung 1: the feature is a beta with SDK types.** Stay typed. Take request types from `anthropic::types::beta`, declare the beta with `add_beta()`, and route the call through `client.beta()`.

```rust
let params = MessageCreateParams::builder()
    .model(Model::ClaudeOpus5_6)
    .max_tokens(1024)
    .messages([BetaMessageParam::user("Hello, Claude")])
    .add_beta(AnthropicBeta::ContextManagement2025_06_27)
    .build();
let message = client.beta().messages().create(params).await?;
```

**Rung 2: the method exists, but a request parameter has no type.** Keep the typed call and add the parameter by name.

```rust
let params = params.extra_field("new_parameter", true);
let message = client.messages().create(params).await?;
```

**Rung 3: the response carries a field with no type.** Run `cargo add serde_json`, convert the message to JSON and index into it. An absent field comes back as null.

```rust
let fields = serde_json::to_value(&message)?;
println!("{}", fields["new_field"]);
```

**Rung 4: the endpoint has no method at all.** The client exposes HTTP methods, `get()` and `post()` among them, that take a path. `json_body()` attaches a JSON payload.

```rust
let body = json!({ "name": "my-widget" });
let widget: Value = client.post("/v1/widgets").json_body(&body).await?;
```

The names `new_parameter`, `new_field` and `/v1/widgets` are placeholders for whatever the new feature defines. Rungs 2 and 3 work field by field, so the rest of the request and response keeps its types. On rung 4 you write the path and body yourself, and the example receives the result as a JSON `Value`.